**Decision guide: choosing a model from the current Claude lineup**

Four models make up the current lineup, and size limits do not separate them. Each has a 1M-token context window and a 128K maximum output on the synchronous Messages API. The choice rests on price, thinking behavior and knowledge cutoff.

| Model | Input / output per million tokens | Thinking | Default effort | Knowledge cutoff |
| :-- | :-- | :-- | :-- | :-- |
| Claude Fable 5.2 | $8 / $40 | Adaptive (always on) | `high` | Jun 2026 |
| Claude Opus 5.6 | $4 / $20 | Adaptive (always on) | `medium` | Oct 2026 |
| Claude Sonnet 5.6 | $2 / $10 | Adaptive (always on) | `medium` | Oct 2026 |
| Claude Haiku 5.5 | From $0.10 / $0.50 | Adaptive | `medium` | Jun 2026 |

Adaptive thinking means that the model decides how much to think. The effort parameter steers it and controls thinking depth, latency and cost, so pick a level for each workload. The defaults shown apply on the Claude API. Extended thinking, the manual `budget_tokens` mode, belongs to earlier models.

- **The lowest base price matters most:** Claude Haiku 5.5.
- **The most recent knowledge matters:** Claude Opus 5.6 or Claude Sonnet 5.6, both reliable through October 2026.
- **You already run the legacy Claude Sonnet 5.5:** Claude Sonnet 5.6 keeps the $2 / $10 price, 1M context and 128K output. The default effort moves from `high` to `medium`, the cutoff from June to October 2026, and adaptive thinking becomes always on.